`archive` is the only form-data field of Validate Plugin Marketplace Archive, a Claude Plugins API endpoint for Claude Enterprise organizations without HIPAA readiness enabled. It holds a `.zip` of the marketplace directory, with the contents at the root or wrapped in one folder as a Git host's download produces. The zip is sent as a file part with a filename, is DEFLATE- or STORE-compressed, and is at most 32 MB. A larger archive returns 413. A part with no filename, a second archive part or any other form field returns 400.

```bash
curl https://api.anthropic.com/v1/organizations/plugin_marketplaces/validate_archive \
    -H 'Content-Type: multipart/form-data' \
    -H 'anthropic-version: 2026-10-21' \
    -H "Authorization: Bearer $ANTHROPIC_API_KEY" \
    -F 'archive=@/path/to/archive'
```